# How the Claude Agent SDK for TypeScript launches Claude Code

The Claude Agent SDK for TypeScript runs an agent by spawning Claude Code as a subprocess, called the CLI subprocess. Several releases between 0.2.89 and 0.2.118 shaped what is launched and what the host application hands to it.

**The executable.** Before version 0.2.113, the SDK ran bundled JavaScript. That release switched it to a native Claude Code binary, which arrives as a per-platform optional dependency.

**The environment.** The meaning of `options.env` moved twice. Version 0.2.111 made it an overlay on the inherited `process.env`. Version 0.2.113 undid that as a breaking change, and `options.env` once more replaced `process.env` for the subprocess. Under the replacing behavior, adding or overriding a single variable requires spreading the parent environment first:

```ts
const options = {
  env: { ...process.env, MY_VAR: "x" },
};
```

**The trace.** Also in 0.2.113, the SDK began forwarding the caller's active OpenTelemetry trace context to the subprocess, so that spans parent under the caller's distributed trace.

**The policy.** An embedder, meaning an application that hosts the SDK, gained `Options.managedSettings` in 0.2.118. It delivers policy-tier settings to the spawned CLI in memory. Those settings are honored below managed sources that IT controls.

**The timing.** Starting a subprocess has a cost, and `startup()`, added in 0.2.89, lets an application pay it early by pre-warming the CLI subprocess ahead of `query()`. The release reported a first query roughly 20x faster when the startup cost can be paid upfront. `startup()` and `WarmQuery` joined the public TypeScript API in 0.2.111.